A translation agency's agent submits finished documents to client portals and downloads new source files. The developer wants one place that decides which files may be sent out and whether the model gets told where a download landed on disk. The agent runs `claude-opus-5-5` through the beta browser toolset in the Claude Python SDK.

That place is a `BetaFilePolicy`. It vets the paths and document IDs of each upload, and it determines whether Claude sees a download's path. The SDK ships one, `BetaLocalFilePolicy` (`BetaNodeFilePolicy` in TypeScript), which checks paths on the filesystem of the process running the SDK. If the agency's browser is remote, meaning it doesn't share that filesystem, the shipped policy offers no protection. The driver then needs its own `BetaFilePolicy` that checks upload paths where the browser runs, or `file_upload` stays off.